In a chemistry tutoring tool, each part of Claude's streamed reply should get its own panel. The developer has been scanning the words for blank lines to guess where one part ends and the next begins.

The Claude API marks those boundaries itself. A reply consists of content blocks, such as text or `tool_use` blocks, and three stream events track them. `content_block_start` fires when a new block begins. `content_block_delta` brings an incremental update for each token or chunk. `content_block_stop` fires when the block finishes. A panel can open, fill and close on those events, as in this Python SDK loop:

```python
with client.messages.stream(
    model="claude-opus-5-6",
    max_tokens=64000,
    messages=[{"role": "user", "content": "Explain covalent bonds"}]
) as stream:
    for event in stream:
        if event.type == "content_block_start":
            print(f"[open {event.content_block.type}]")
        elif event.type == "content_block_delta":
            if event.delta.type == "text_delta":
                print(event.delta.text, end="", flush=True)
        elif event.type == "content_block_stop":
            print("\n[close]")
```